Security posture data joined the Compliance API on November 5, 2026, as a beta for Claude Enterprise organizations. It arrived in two parts. The Activity Feed began to record changes to attestations on the **Security posture** page, which is in claude.ai **Organization settings**. An endpoint returned the current Security posture results of an organization:

```
GET /v1/compliance/organizations/{organization_id}/security_posture
```